**Worked example: who can do what with one batch of LP statements**

Suppose an upstream system has generated a batch of LP (limited partner) statements that have not yet gone out. The Statement Auditor, a managed-agent template named `statement-auditor` in Anthropic's anthropics/financial-services repository, exists for this moment: it audits pre-generated LP statements ahead of distribution. Three questions about the batch show how responsibility is divided.

*Which part of the agent opens the statements?* That is `statement-reader`. The generated statements count as untrusted documents, and `statement-reader` is the single tier of the template's three that touches them. While doing so it can use `Read` and `Grep` and nothing else, and it has no connectors.

*Which part writes the result?* That falls to `flagger`, the Write-holder. Its tools are `Read`, `Write` and `Edit`; it has no connectors and never touches the untrusted statements. Its output is a spreadsheet whose name carries the batch identifier in place of `<batch>`:

```
./out/signoff-<batch>.xlsx
```

*Who sends the statements out?* The agent does not. It recommends either pass or hold, and the template's README places this limit under the label "Not guaranteed", in these words: "this agent recommends pass/hold; IR distributes after human sign-off." If the agent recommends pass for the batch, a person still has to sign off, and IR (investor relations) then handles distribution.